**`error.details.error_code` is missing on a bunch of my Claude API errors. Bug?**

No, that's expected: only some Claude API errors include it. An error `type` can cover several causes, and the error code, where present, names one of them. For instance, `enforced_spend_limit_reached` narrows down a 429 `rate_limit_error` on the Messages API.

Treat the field as optional extra detail. When it's absent, branch on the error's `type` or the HTTP status. Do the same when you get a code you don't recognize, because the set of codes can grow. The `ErrorDetails` entry in the API reference has the full list.